Three changes to a memory store have event types in the Claude API's webhooks, which are in beta: the store's creation, its archiving and its deletion. In each case the payload's `data` names the store that triggered the event in `memory_store_id`, and it gives the organization and workspace in `organization_id` and `workspace_id`. A deprecated `id` field is included too. A handler tells the three changes apart by `data.type`, which is `memory_store.created`, `memory_store.archived` or `memory_store.deleted`.